**Q: I wrote an Agent Skill with really detailed instructions, but my agent almost never uses it. Which part of the skill decides whether it gets picked up?**

Check the `description` field in the frontmatter of your `SKILL.md` file. In Agent Skills, that field is the primary mechanism an agent uses to decide whether to load a skill for a given task. Detailed instructions only help after the skill has been activated.

A description can fail in two directions. An under-specified one leaves the skill unused on tasks where it should have triggered, which sounds like your situation. An over-broad one causes the skill to trigger on tasks where it shouldn't. As you revise yours, aim for wording that avoids both problems instead of simply widening it until it fires.